Little editing is usually needed to turn a private MCP server's tools into custom tools for a Claude Managed Agents (beta) agent. Names and descriptions are kept by the Anthropic SDK's MCP helpers, and most schemas go through as written. You rename, trim, or inline only where a declaration breaks an API rule, for instance a name that matches the built-in `bash` tool or a schema containing `$ref`. The ordinary keywords that MCP servers tend to produce, `title` and `additionalProperties` for example, are accepted in `input_schema`.